**Worked example: a refreshable MCP credential in Terraform**

Suppose an MCP server uses OAuth and its credential supports token refresh. With the Anthropic Terraform provider, that credential is an `anthropic_beta_vault_credential` whose `auth.mcp_oauth` block contains a `refresh` block. Values in angle brackets below are placeholders.

```terraform
resource "anthropic_beta_vault_credential" "example_beta_vault_credential" {
  vault_id = anthropic_beta_vault.example_beta_vault.id
  auth = {
    mcp_oauth = {
      mcp_server_url = "https://example-server.modelcontextprotocol.io/sse"
      refresh = {
        client_id                = "<client ID>"
        refresh_token_wo         = "<refresh token>"
        refresh_token_wo_version = 1
        token_endpoint           = "<token endpoint URL>"
        scope                    = "<scope>"
        token_endpoint_auth = {
          client_secret_post = {
            client_secret_wo         = "<client secret>"
            client_secret_wo_version = 1
          }
        }
      }
    }
  }
}
```

Four arguments in `refresh` are required, and the example sets all of them: `client_id`, `refresh_token_wo`, `token_endpoint` and `token_endpoint_auth`. The other three, `refresh_token_wo_version`, `resource` and `scope`, are optional.

The `client_id` is the OAuth client ID used when the access token is refreshed, and `token_endpoint` is the sensitive URL used for that refresh. Both are fixed for the life of the credential, since an edit to either one makes Terraform destroy the resource and create it again.

When the current access token expires, the API uses `refresh_token_wo` to get a new one. That argument is sensitive and write-only: Terraform never stores it, and setting it needs Terraform 1.11 or later. The example starts `refresh_token_wo_version` at `1`. A later refresh token reaches the API in place only when that number changes too.

The example sets `scope`, the OAuth scope for the refresh request, and leaves out `resource`, the OAuth resource indicator. Changing `resource` destroys and re-creates the credential.